Your sole copy of a secret may live in the new Compose directory of a self-hosted Claude Managed Agents deployment, in files that are overwritten when the upgrade is run again. A Docker Compose rollback therefore has two file steps: copy those files out of the new directory, then open their counterparts in the directory that the stack used before the upgrade. In both directories the files are:

```
.env
compose.config.yaml
```